**Q: I'm on the free plan, so I figure my Claude chats get sold or used to target me with marketing. Right?**

No. Data that Claude Free, Pro and Max users share to help improve Claude is used solely to make Claude better for everyone. Anthropic does not use such personal data to contact people, to build profiles about them, or to try to sell or market anything to them, and it does not sell the information itself to any third party. This holds for Claude Code sessions on those accounts too. Separately, conversations flagged by Anthropic's safety classifiers may still be used to improve internal trust and safety models, detect harmful content, enforce policies, or advance safety research.